**`otlpEndpoint` with an `https://` address**

`otlpEndpoint` is the key that tells Claude Desktop on third-party (3P) where the organization's OpenTelemetry collector is. Giving it an `https://` address brings a certificate requirement. Each device opens its own connection to the collector, so the collector must present a TLS certificate that the operating system on that device trusts.

```json
{
  "otlpEndpoint": "https://otel-collector.example.com:4318"
}
```